A permission rule that isn't in the `.claude/settings.local.json` at your repository root may be coming from a second copy. Look in the directory you launched Claude Code from, since rules stored in a local file there can remain in effect. For most keys that take one value and appear in both copies, `model` among them, the root copy wins. The second file dates from releases earlier than Claude Code v2.1.211, which wrote it to the starting directory.